**Permission modes and permission rules in Claude Code**

Claude Code controls approval at two levels of detail, one broad and one fine-grained.

The broad level is the *permission mode*, the baseline approval behavior for a session. Six values exist:

- `default`
- `acceptEdits`
- `plan`
- `auto`
- `dontAsk`
- `bypassPermissions`

One of them appears under two names. The CLI, the VS Code extension, the JetBrains extension and the desktop app all display the `default` mode as **Manual**. Claude Code also accepts `manual` as an alias for the value, so `manual` and `default` select the same mode. Someone who sees Manual on screen and `default` in a list of modes is looking at one mode, not two.

How you switch depends on where you work. In the CLI, pressing `Shift+Tab` cycles the mode. VS Code, Desktop and claude.ai offer a mode selector for the same purpose.

The fine-grained level is the *permission rule*. A rule is an entry in your settings that looks at a tool invocation, compares the tool name and an argument pattern, and then allows the call, asks about it or denies it. Rules sit on top of the permission mode as more specific controls.

When several rules could apply to one call, order settles the outcome. Claude Code checks deny rules first, ask rules second and allow rules last, and the first match wins. A call that matches both a deny rule and an allow rule is therefore denied, and a call that matches both an ask rule and an allow rule leads to a question.